Route descriptions for a climbing gym app come from Claude Platform on AWS, and a new kids' program needs a workspace of its own. The developer wonders which region it will land in and whether one Terraform run can both create and use it.

The Anthropic Terraform provider's `anthropic_workspace` resource creates the workspace in the `aws_region` of its provider block. Using it takes two configurations. The first points at an existing workspace and applies the resource:

```hcl
provider "anthropic" {
  platform       = "aws"
  aws_region     = "us-west-2"
  aws_account_id = "123456789012"
  workspace_id   = "wrkspc_01AbCdEf23GhIj"
}

resource "anthropic_workspace" "kids" {
  name = "kids"
}
```

Here the new workspace ends up in `us-west-2`. The second configuration has its own provider block, with `workspace_id` set to the new workspace's ID and `aws_region` set to that workspace's region.